**Which context edit works alongside `thread`?**

An application that relies on context editing in the Claude Messages API needs to check its settings before adding the `thread` field for message threads (beta header `message-threads-2026-08-12`), which lets later requests send only new messages. Nearly all context editing is unavailable there, so the application either removes it or sends requests without `thread`. The single configuration that a threaded request accepts is `clear_thinking_20251015` set to `keep: "all"`.